Opening a Zoom Team Chat chatbot's webhook URL in a browser is not a useful test of the endpoint. Browsers issue GET requests, and the webhook route is built for the POST requests that Zoom sends when events such as slash commands happen. The browser therefore shows "Cannot GET /webhook". In its table of common webhook issues, the Team Chat webhook guide of the Zoom plugin, kept in anthropics/knowledge-work-plugins, marks this as normal and says to test with POST or with Zoom instead.